**Matching exported transcripts to their Slack channel**

To tell which Slack channel a Claude Tag transcript belongs to, look for the channel's agent ID, because that is how transcripts identify it. The export has to happen ahead of channel removal, which permanently deletes sessions and transcripts, even for a session in progress. Deletion isn't always complete, though, as some restarted or expired sessions can persist with their transcripts. A Claude Enterprise organization can perform this channel removal with the beta Claude Tag API.